# Design note: storing flat and nested Compliance API activities

**Context.** An internal dashboard ingests the Claude Compliance API feed from `GET /v1/compliance/activities`. Activities put their details in different places, so a single table layout does not suit them all.

**Flat activities get one row each.** Verification events keep their details at the top level of the activity. `verification_evidence_submitted` means that evidence was submitted for an organization's verification, so its row stores `actor`, `verification_id` (the verification's tagged ID) and `verification_type` (the type of verification concerned). `verification_portal_account_linked` means that an account was linked to the organization in the Verification Portal, so its row stores the `account_id` string that identifies the linked account, along with `account_type`. New `account_type` values may be added over time, so that column accepts any text.

**Settings activities get one row per update.** A `claude_user_settings_updated` activity lists personal setting changes in its `updates` array, and each entry becomes a child row. An `account_advisor_memory_enabled` entry is a typical case: the user switched their own setting for the account advisor's memory on or off, and the change applies to the organization named in the event. The child row therefore links back to the parent's `organization_id`. Its `previous_value` and `current_value` are optional and can be a boolean or null, so both columns are nullable.

**Some child rows have no values at all.** The API omits values for `cowork_global_instructions`, `claude_code_pr_steward_instructions` and `conversation_preferences`, which arrive with only a `type`. The dashboard labels these rows "updated" and offers no before-and-after view for the Cowork global instructions, PR Steward instructions or conversation preferences.